**Both my agent file and my deployment file are Markdown, so I pasted the system prompt under the frontmatter in each. Is that how Claude Managed Agents reads them?**

Only the agent file works that way. With `ant apply`, the Markdown body of `agents/<name>.md` is the system prompt. The body of `deployments/<name>.md`, the file that defines a scheduled deployment, becomes a `user.message` kickoff, the message that starts the work. Your pasted prompt would arrive as a user message, so replace it with the task you want the run to perform.

For an Outcome kickoff the layout changes: put `initial_events` in the deployment's frontmatter, next to `schedule` and `async_tools`, and leave the body empty. A deployment file uses a body or `initial_events`, never both.